To find out why one Messages API call on Claude Platform was handled under Enterprise Frontier Safeguards (EFS) and another wasn't, check which workspace each call used. EFS is the beta Zero Data Retention offering for eligible organizations, and it takes effect for a whole workspace regardless of model. The workspace, in turn, is selected by what the caller sent with the request: its Developer API key or its workspace ID. Calls that send the key or ID of an EFS workspace get EFS.